# Keeping shortcut files in a folder of your choosing

Elena's repository already stores prompt files in its own layout, and she doesn't want to copy them into another folder just to use them in her Claude Code plugin.

These files are commands, single Markdown files run by name, and Claude Code normally finds them by scanning `commands/`. The `commands` key in the manifest, `.claude-plugin/plugin.json`, changes that. It is needed in only two cases: keeping command files somewhere other than `commands/`, or defining a short command inside `plugin.json` with no separate Markdown file.

The key accepts three forms:

* a path
* an array of paths
* an object that maps each command name to either a `source` file or inline `content`

Elena sets the key to the path where her files live. Once it is set, Claude Code reads the key instead of scanning `commands/`, so the key replaces the default folder and doesn't add to it.